**Worked example: what did one session change in memory?**

A team running Claude Managed Agents notices that a note in a memory store, the persistent memory shared across sessions, reads differently after a certain session. They want to see the edits tied to that session.

The store's change history consists of memory versions, one snapshot per mutation. ListMemoryVersions accepts six filters: `memory_id`, `operation`, `session_id`, `api_key_id`, `created_at_gte` and `created_at_lte`. Here the team narrows by session and by kind of change. Of the three possible `operation` values (`created`, `modified`, `deleted`), an edit to an existing note corresponds to `modified`.

```bash
curl "$BASE_URL/v1/memory_stores/$STORE_ID/memory_versions?session_id=$SESSION_ID&operation=modified" \
  -H "x-api-key: $API_KEY" \
  -H "anthropic-version: 2026-10-21" \
  -H "anthropic-beta: agent-memory-2026-07-22"
```

In this shell code, `BASE_URL` holds the Claude API address and the other variables hold the team's key and IDs. Results are ordered newest-first, so the session's last matching edit leads the list.

To read the text of an edit, the team takes its `memver_...` ID and calls GetMemoryVersion, which repeats the list fields and includes the complete `content`:

```bash
curl "$BASE_URL/v1/memory_stores/$STORE_ID/memory_versions/$VERSION_ID" \
  -H "x-api-key: $API_KEY" \
  -H "anthropic-version: 2026-10-21" \
  -H "anthropic-beta: agent-memory-2026-07-22"
```

Had the question been about the whole life of one note, `memory_id` would have been the filter to choose.